**We store one database row per tool result and replay each as its own message. Any downside?**

*Claude API. Our calls come one at a time even when they could run together.*

That history format is the likely cause of the sequential calls. Tool results belong together in a single user message, rather than one per turn.

When you rebuild the conversation, group the rows by assistant response. For a response with three `tool_use` blocks (the model's tool requests), build one user message containing three `tool_result` blocks, one for each. A `tool_result` must be the first content block, with all results ahead of any text. Missing a result or leading with text produces `tool_use ids were found without tool_result blocks immediately after`.